**Terminal configuration for the Claude Code CLI**

Terminal configuration, in the context of the Claude Code CLI, means adjusting a terminal so that it sends the right signals to Claude Code. It is optional, because Claude Code works in any terminal without configuration. You need it only when something specific misbehaves, for example when Shift+Enter submits the message instead of inserting a newline, or when Option-key shortcuts do nothing on macOS. It is distinct from keybindings, which change the keys that Claude Code itself responds to.